Later applies depend on the folder you used the first time you ran the Terraform setup file for customer-owned storage on Amazon S3 in Enterprise Frontier Safeguards (beta). Since the file defines no backend block, the state stays in that folder, and everything in it should be kept, including `terraform.tfstate`, `.terraform/`, and `.terraform.lock.hcl`. Without the state, your next apply fails when it reaches the bucket. The fix is to restore the state or to bring the resources back with `terraform import`.